Amir is writing a shell script that runs Claude Code without a person at the keyboard and changes the model along the way. He worries that each run will overwrite the model his everyday terminal sessions start on.

Claude Code's non-interactive mode, started with the `-p` flag, treats `/model` differently from an interactive session. In an interactive session, typing `/model <name>` saves the choice as the default for new sessions by writing the `model` field in user settings. Under `-p`, a model set with `/model` applies to the current session only, so Amir's saved default is left alone.

A version condition applies: `/model` in non-interactive mode requires Claude Code v2.1.205 or later. If the machine running the script has an older version, `claude update` upgrades it. The `--model` flag is another option, and it also applies only to the session launched with it.